Oren administers an LLM gateway and gave his Claude Opus 4.8 route a friendly alias, `mail-helper`. Users report that the picker at the bottom of the Claude pane in Outlook isn't there, although Opus 4.8 is a model that Outlook supports.

Claude for Outlook reads the model family and version from the model ID. On Foundry direct, and on a gateway using the default `gateway_api_format: anthropic`, it shows no model menu when the connection offers no model under an ID that it accepts. A supported model (Claude Opus 4.7 or later, or Claude Sonnet 5 or later) isn't enough if its ID is a gateway alias lacking the Anthropic model ID, or a Microsoft Foundry deployment name other than the default.

Oren needs an alias that includes the whole Anthropic model ID, such as `prod-claude-opus-4-8`, listed in the gateway's `GET /v1/models` response for his users' tokens.